To see Claude API calls as traces in an observability platform, a TypeScript or JavaScript application needs a record of each request it makes. The Anthropic TypeScript SDK emits such a record, called a span, for each request it sends, and those spans can be sent on to the platform. What triggers this behavior is a step in the application itself: registering an OpenTelemetry tracer provider.